What does this category value mean, which models send it, and what should my application do about it? Those three questions come up when a declined Claude Platform request is labeled with a refusal category. Anthropic answers all of them value by value, covering scope, the models that return the value, and handling. The reference that holds these answers is titled "Refusal categories."